**Why well-formed web tool settings can still be rejected**

Correct formatting is not always enough when you create or update an agent, or a session with `tools`, in Claude Managed Agents (beta header `managed-agents-2026-04-01`). Three values depend on the search and fetch providers. A site that Anthropic's crawler may not access is refused in `allowed_domains`. A time zone must be a valid IANA name, such as `America/Los_Angeles`, to pass as `user_location.timezone`. A country outside the search provider's support fails as `user_location.country`, and that error message ends in `user_location.country: not a country the search provider supports`.